**`CLAUDE_CODE_ENABLE_AUTO_MODE` (Claude Code 2.1.158)**

`CLAUDE_CODE_ENABLE_AUTO_MODE` is the variable that Claude Code 2.1.158 named for opting in to auto mode on Bedrock, Vertex and Foundry. That release made auto mode available on those three providers for two models, Opus 4.7 and Opus 4.8. Users opted in by setting the variable to `1`:

```
CLAUDE_CODE_ENABLE_AUTO_MODE=1
```